Priya manages a support team at a furniture retailer. She joins a Slack incident thread two hours late, has never heard of the service everyone is discussing, and needs to tell her agents what customers are running into.

The claude-tag-oncall plugin, a set of oncall skills for @Claude Tag in Slack kept in the anthropics/claude-tag-plugins repository, is written with her in mind. It tells Claude to address every post to a "zero-context reader": someone who has never seen the service or the incident. The rule covers interim updates, findings, handoffs and write-ups alike. Each post says what the thing is, what users see, since when, and what is being done, in short plain sentences. Priya can open any one of those posts and brief her agents without scrolling back through the thread.